**Why an RTMS backend keeps track of active sessions**

Preventing duplicate join attempts is the reason for a backend to keep track of which sessions are active. A second join is harmful because the newer connection displaces the one already receiving media: each stream supports a single connection. The Zoom Plugin's zoom-rtms skill, found in the anthropics/knowledge-work-plugins repository, states this limit for Zoom Realtime Media Streams (RTMS) as "Only 1 connection per stream" and pairs it with the instruction "Track active sessions".